The end of a run is often not the last activity in a Claude Managed Agents (beta) session. While any workflow run (an execution of the agent's multi-agent program) is open, running or idle, evaluation of a defined outcome doesn't start. Afterward the agent takes a turn to read the run's result, and that turn can start the evaluation. It can also launch a fresh run, which means repeating your check for open runs and watching for another `workflow_run.created`.